An application might reach a tunneled MCP server from a Managed Agent session and also list the server's URL under `mcp_servers` in its Messages API requests. When the tunnel may be compromised, both references have to go. The timing is fixed: the tunnel stack is already stopped, and the tunnel is not yet archived. In the Claude Platform breach procedure for MCP tunnels (research preview; Claude Enterprise has its own), this is called detaching the upstream MCP servers.